**Code review: system messages in a pricing assistant on Claude Sonnet 5.6**

The change under review builds this Messages API array for `claude-sonnet-5-6`. It uses mid-conversation system messages, which are `role: "system"` entries inside `messages`.

```json
"messages": [
  {"role": "system", "content": "You are a pricing assistant."},
  {"role": "user", "content": "What is the total for 17 units? Number only."},
  {"role": "system", "content": "<text fetched from a supplier web page>"}
]
```

**Comment 1, first entry.** A system message with content is not allowed as the first item of `messages`. This sentence applies from the beginning of the conversation, so move it to the top-level `system` field. Appended system entries are for the point where a new instruction starts to apply.

**Comment 2, fetched text.** Claude handles system content as instructions from the operator and follows it. Putting a web page there hands operator-level authority to whoever wrote the page. The same risk covers raw tool output and retrieved documents. Return this material in a `tool_result` block, and keep applying the usual mitigations for jailbreaks and prompt injection.

**Comment 3, position after a calculation.** Even text that we wrote ourselves would be a problem in the third slot. On Claude Sonnet 5.6, when a question asks for only the result of a calculation, a system message with instructions or reference text immediately after it can lead to a wrong answer. Our own guidance should go ahead of the question, within the same user message:

```json
{"role": "user", "content": "Our list price is $4 per unit. What is the total for 17 units? Number only."}
```

Requested changes: remove both system entries from `messages`.